**Repositories as session resources: a textbook passage on Claude Managed Agents (Ruby SDK)**

In Claude Managed Agents, an agent is a persistent object that is created once and referenced by ID, and a session is started from that agent and an environment. Code hosted on GitHub reaches a session as a *resource*, an item mounted into the session. The Ruby SDK, which exposes Managed Agents under the `client.beta` namespace, takes resources in the `resources:` array of `client.beta.sessions.create`, and a repository is an entry with `type: "github_repository"`.

Three more fields complete the entry. `url` is the repository's address, `mount_path` is the place where it is mounted, and `authorization_token` holds a GitHub token.

```ruby
session = client.beta.sessions.create(
  agent: agent.id,
  environment_id: environment.id,
  async_tools: {type: "enabled"},
  vault_ids: [vault.id],
  resources: [
    {
      type: "github_repository",
      url: "https://github.com/org/repo",
      mount_path: "/workspace/repo",
      authorization_token: "ghp_your_github_token"
    }
  ]
)
```

This call carries two separate GitHub credentials. One is visible: the token on the resource belongs to the mounted repository. The other is stored elsewhere: the credential for the GitHub MCP server is kept in a vault, a container for credentials, and the session receives it through `vault_ids: [vault.id]`.

Because `resources` is an array, a session is not limited to a single repository. Each further repository is another `github_repository` hash, for instance `https://github.com/org/frontend` mounted at `/workspace/frontend` next to `https://github.com/org/backend` mounted at `/workspace/backend`. Each hash states an `authorization_token` of its own, and the same value can be written in both.